Credentials for a plant's systems have one allowed route when the Claude for Manufacturing plugin is being connected: customer IT supplies them through a secure path. They are kept out of skill files, out of prompts, and out of the chat, and Claude is not to accept one typed into the conversation. This rule is written into `custom-connector`, the plugin's skill for reaching manufacturing systems that have no vendor MCP.